**I ship one Claude integration across several clouds. Does the beta for thinking block binding have a different name on each?**

The name stays the same, and only its placement changes. Thinking block-binding controls consist of `thinking.block_binding` and `input_transformations`. They are in beta as `thinking-binding-controls-2026-08-01` on the Claude API, Claude Platform on AWS, Amazon Bedrock and Google Cloud Vertex AI.

On Claude in Amazon Bedrock and on Vertex AI, send the value as an HTTP header:

```
anthropic-beta: thinking-binding-controls-2026-08-01
```

On Bedrock's InvokeModel API, put it in the `anthropic_beta` field of the request body instead.

Microsoft Foundry is unconfirmed, meaning support hasn't been verified either way. Wherever the header is rejected, use strip-and-retry.